**Removing Code while keeping the Claude tab**

An organization that runs Claude Desktop on third-party (3P) can take Code away from users and leave the Claude tab working as before. Code is the Claude Code interface built into the app, and devices have it unless an administrator turns it off. After the change, users can't open it. The setting that does this is `isClaudeCodeForDesktopEnabled`, given the value `false` in the Claude Desktop on 3P configuration.